A data scientist on a managed Mac tries to reach a brand-new GPU server from Claude Desktop. She expects a question about whether she trusts the machine, but no question appears and the connection is refused. Her company recently tightened which programs may run on laptops.

The likely cause is a blocked sign-in helper. In Claude Desktop 4.16336.0 or later on macOS and Linux, `ssh` shows its prompts through a helper program named `claude-ssh-askpass`. When that helper can't start, Claude Desktop can't ask the user to trust an SSH host key (the key that identifies a server) that isn't on record, and `ssh` refuses that host. Her administrator should let both Claude Desktop and `ssh` start `Claude.app/Contents/Helpers/claude-ssh-askpass`. On Linux, the file to allow is `claude-ssh-askpass` in the `resources` folder of the app's installation.